**Do project tags work with `chan_` project IDs?**

*The samples I've seen pass `claude_proj_` IDs. Mine start with `chan_`. Supported?*

Yes. The Admin API's project tag endpoints (beta, for eligible Claude Enterprise organizations) handle both kinds of claude.ai project. Classic projects bundle chats and have IDs beginning with `claude_proj_`. Projects in the new projects experience are one ongoing conversation in which Claude coordinates related work, and their IDs begin with `chan_`.

Put your `chan_` ID wherever a sample has a `claude_proj_` ID. This Python SDK call sets a tag, a label for grouping usage and cost:

```python
client = anthropic.Anthropic()

project_tags = client.beta.organization.apps.projects.tags.update(
    "claude_proj_01KGp4eZNug9ri4kE35RSppq",  # or a chan_ ID
    tags={"cost_code": "CC-4410"},
)
```

To get a `chan_` ID, copy it from the project's claude.ai URL, after `/project/` and before any question mark.